**Making a go/no-go list of which Claude workloads can move to the faster output option. Anything I should cross off right away?**

Cross off two categories. Fast mode, which you request with `speed: "fast"` on the Messages API for up to 2.5x higher output tokens per second at premium pricing, is not available with the Batch API, so any job you submit as a batch is out. It is also not available with a Priority Tier commitment, which removes the traffic running under that commitment. For the workloads left on your list, the next thing to check is whether the model has fast mode on your platform. On the Claude API's Messages API, it is available for Claude Fable 5.2, Claude Mythos 5.2 and Claude Opus 5.5, and it is in research preview for Claude Opus 5.